**Where does the Anthropic SDK look for its config directory?**

*Need the paths for a Mac laptop, Linux CI, and one Windows box.*

The Anthropic SDK checks the `ANTHROPIC_CONFIG_DIR` environment variable first. Without it, the location depends on the operating system:

- Linux and macOS: `~/.config/anthropic`
- Windows: `%APPDATA%\Anthropic`

So your Mac and your Linux CI runners share the same default path, while the Windows machine uses the folder under `%APPDATA%`. This directory is where profiles live, the named configuration files that the SDK and the `ant` CLI read. To keep them somewhere else on any of the three machines, point `ANTHROPIC_CONFIG_DIR` at that directory.